To learn whether Claude Code is aimed at your organization's LLM gateway (the proxy placed before the model provider), start a session and type `/status`. The menu opens on the **Status** tab. One entry there exists only if a gateway address has been set, so a missing entry tells you that no gateway is in use yet. The entry to look for is labeled `Anthropic base URL`.